Cost per classification in a Claude ticket routing evaluation is worked out from the input and output tokens that each API call consumed. The response object from `client.messages.create` in the Anthropic Python SDK reports those counts, and the evaluation function hands them back as its last return value. The attribute that supplies them is `message.usage`:

```python
usage = message.usage
# ...parse the response and compare intents...
return summary, intent, correct, usage
```